**RRF works with any number of indexes**

Reciprocal Rank Fusion (RRF), the algorithm that merges search results by rank position, works regardless of how many search indexes are combined. Its formula, `RRF_score(d) = Σ(1 / (k + rank_i(d)))`, sums over search results, with `rank_i(d)` as document d's rank in the i-th result and `k` as a constant. The Claude Academy course on Claude with Google Cloud's Vertex AI lists this as "flexible fusion". A hybrid RAG (retrieval-augmented generation) pipeline is therefore not limited to vector search and BM25.